Editors at a publishing house keep picking their personal Google accounts when Claude Desktop on 3P shows Google's account chooser. The support team has resorted to an illustrated handout telling people which address to type so that they land on the company's own login page.

`inferenceVertexOAuthLoginHint` replaces the handout. This Vertex key, called "Google OAuth login hint" in the app, is a string available since version 1.12603.0. It pre-fills Google's account chooser and forwards the user to the organization's federated identity provider (IdP).

One value can serve the whole staff, because `{username}` expands to the operating system login name. If work addresses match login names, the administrator could set:

```json
{ "inferenceVertexOAuthLoginHint": "{username}@example.com" }
```

An editor logged in to her computer as `mchen` then gets `mchen@example.com` as the hint.